The Design plugin for Claude is built to accelerate design workflows. Its coverage includes six areas: critique, design system management, UX writing, accessibility audits, research synthesis and dev handoff. The plugin spans the whole arc of design work, from exploration to pixel-perfect specs, and it can be added when setting up design tasks in Claude Cowork.